**Q: I edited an earlier message in my chat history, sent the old thinking blocks back, and got a 400. What happened, and can the request go through anyway?**

A thinking block probably failed the conversation check. In the Claude API's beta Messages API (`POST /v1/messages`), a thinking block in `messages` fails this check when it was created in a different conversation or when the messages before it have changed since.

The thinking configuration's `block_binding.prefix_mismatch_behavior` decides the outcome. The default, `"error"`, fails the request with a 400 error. With `"drop_block"`, the failing blocks are removed, the request proceeds, and each removal is reported in `input_transformations`:

```json
{
  "thinking": {
    "type": "adaptive",
    "block_binding": {"prefix_mismatch_behavior": "drop_block"}
  }
}
```

Both the `enabled` and `adaptive` configurations accept `block_binding`. Leaving it out, or sending `null` or an empty object, keeps every default.